**Question: Each prompt in my Claude batch comes from a database row. When the answers arrive, how do I tell which row each one is for?**

Use `custom_id`. Every request that you submit to the Message Batches API carries this identifier next to its `params`, and every result carries the same value back as `result.custom_id`. Build the value from your row's key, such as `"row-4821"`, and use it for the lookup when you read results. In the TypeScript SDK:

```typescript
for await (const result of await client.messages.batches.results(
  messageBatch.id,
)) {
  console.log(result.custom_id, result.result.type);
}
```

The identifier sits on the outer `result` object, so it is there for errored, canceled and expired results too. That tells you which rows still need attention.